A junior doctor about to start night shifts worries about cases she never met in medical school and wonders whether anyone has built a way to rehearse them first. Medkit was made for that problem. It is a learning tool for medical residents or junior doctors that simulates real-life patient encounters in a gamified medical clinic.

Its creator is Bedirhan Keskin, an Istanbul-based physician-turned-software engineer, who built it using Claude Managed Agents and won first place in Anthropic's Built with Opus 4.7 Claude Code hackathon. He described the reason for it this way: "When you're alone in an emergency department with 50 patients waiting and you realize there are cases you never practiced in medical school, you end up practicing them on real patients in real time." In Medkit, the practice happens on simulated patients.